Per-person rows for Claude Tag (Claude in Slack) in the legacy Claude Enterprise usage report may add up to less than the product's total. Work such as `monitoring` a channel, or `proactive` responses that Claude initiated, belongs to no single user and gets a null ID, as does all usage outside Claude Tag. The IDs that do appear come from Slack, like `U0123ABCDEF`, and are not claude.ai user IDs. The field is `claude_tag_user_id` in the Claude API's `GET /v1/organizations/analytics/usage_report` (`read:analytics` key), and neither the `rbac_group_ids[]` filter nor `group_by[]=rbac_group_id` can accompany it.